**Enterprise Frontier Safeguards isn't listed anywhere in my Claude Console. What now?**

Look at the Programs page in the Claude Console (platform.claude.com/settings/programs). If **Enterprise Frontier Safeguards** (EFS) doesn't appear there, your organization needs to apply for it. EFS is the beta Zero Data Retention offering for eligible organizations using Claude's most capable models.

After Anthropic confirms that your organization is eligible, an Organization Admin accepts the terms from that same Programs page. The last step is to follow the EFS setup guide for your platform. These steps are for your organization's own use on Claude Platform, where accepting the terms gives access only to organizations that don't process protected health information (PHI).